`CLAUDE_CODE_SESSIONEND_HOOKS_TIMEOUT_MS` is an environment variable that explicitly overrides the time budget Claude Code gives to `SessionEnd` hooks, which run as a session ends. Its value is in milliseconds. From v2.1.268, the value also becomes the timeout for each hook that has no `timeout` of its own, replacing the 1.5-second default. This command sets the budget to 5 seconds:

```bash
CLAUDE_CODE_SESSIONEND_HOOKS_TIMEOUT_MS=5000 claude
```